**I already have C2SP tlog-tiles tooling. Can I point it at the Access Transparency log and skip the proof endpoints?**

Yes. The checkpoints, tiles and entry bundles of Anthropic's Access Transparency transparency log (beta) match the C2SP tlog-tiles wire format exactly, and every proof can be computed from the tiles, which are the served pieces of the log's Merkle tree of hashes.

`GET /inclusion` and `GET /consistency` exist for convenience. If you do call them, their output needs no trust on your part. Take the hashes a proof endpoint returns and verify them against a signed checkpoint, the statement that commits to every entry through its root hash.